**Q: I spotted a skill called roi-attribution in Anthropic's knowledge-work-plugins repo. What does it do?**

It belongs to the Common Room plugin, which sits in the partner-built folder of the anthropics/knowledge-work-plugins GitHub repository. The skill ties what sales reps did in Common Room to Salesforce outcomes: opportunities, pipeline and closed won deals.

The work follows a fixed order. It first agrees the customer's definitions, covering stages, opportunity types, amount, match rule and timing. After that it counts the outcomes and attributes them to rep actions where the data allows. The skill can also save the attributed accounts as a Common Room segment.